**Q: I've run security programs for years and I'm looking for a mental model. If an agent starts acting against what we intended, what kind of threat is that closest to?**

An insider threat, in the view of Anthropic Deputy CISO Jason Clinton. His CISO's guide to agentic AI states that an agent that drifts out of alignment with your intent "is indistinguishable from an insider attack." He notes that the security industry spent 2019-2022 formalizing insider risk as a discipline distinct from perimeter defense. That work recognized that the most dangerous external attack vector in a system is often one that compromises someone who already has legitimate access.